**Troubleshooting: a Claude Tag event is missing from the Activity Feed**

This entry applies to the Claude Tag API, which is in beta for Claude Enterprise organizations only.

**Nothing appears for a whole period.** Check whether the Compliance API was on for your organization at that time. The feed records changes only while it is on, so anything done before it was first turned on, or while it was off, has no event.

**One request left no trace.** Three kinds of request record nothing: a `GET`, a request refused before anything was stored, and a request that changed nothing. A request that changes nothing but sends a secret is the exception to the last case.

**Attaching a Bundle produced a single event.** That is expected. A Claude Tag Bundle is called a proxy profile in event names, and attaching one with the API records only `ccr_agent_proxy_profile_bound`. The related events have other triggers: `ccr_agent_proxy_profile_unbound` is for detaching, and `ccr_agent_proxy_profile_updated` is for changed instructions, repositories, or plugins.

**A channel was removed, but no detach events followed.** Removal does detach the channel's Bundles, but no event is recorded for each Bundle. Read `ccr_agent_deleted` as detaching all of them.

**A Bundle change returned `503`.** The feed and the stored state might disagree, in a way that depends on what the request targeted:

| Target | Possible mismatch | Read this to check |
| --- | --- | --- |
| Plugins | No event recorded | The plugin list |
| Repositories | An event with an empty list of repository changes | The repository lists |
| Credentials | Events even if nothing was stored | The credential list |
| Domain entries | Events even if nothing was stored | The domain entries |